**Two Compliance Access Keys here: key A carries just `read:compliance_org_settings`, and key B has `read:compliance_org_data`. Which one needs replacing, and can I simply edit its scopes?**

Only key A has a problem. Its single scope is retired, so each call that it makes to the Compliance API organization settings endpoint, `GET /v1/compliance/organizations/{organization_id}/settings`, fails with a 403 `permission_error`. Editing is not possible, because a Compliance Access Key's scopes are immutable after creation. Replace it in this order:

1. Create a new Compliance Access Key with `read:compliance_org_data` selected.
2. Update the integration to use the new key.
3. Delete the old key.

Key B can stay as it is. The retirement does not affect a key that already carries `read:compliance_org_data`.